Direct requests to a Claude API endpoint such as `https://api.anthropic.com/v1/messages` can be authenticated with a sign-in that a developer already made for the command line. The HTTP client, `curl` for instance, sends an access token as a bearer token in `Authorization`, and `ant auth print-credentials --access-token` prints that token. Behind it are the `ant` CLI credentials established by `ant auth login`. A CI job should take another route and use Workload Identity Federation.